A senior partner reviewing a junior colleague's work asks a pointed question: if the figures were pulled up through a chat assistant, who actually calculated them, and can they be traced? When the tool is the Conquest MCP Server, which connects Conquest to Claude, the listing gives a direct answer. The calculations come from Strategic Advice Manager® (SAM), described as Conquest's AI expert system. In the listing's words, SAM "does the math, so every number stays explainable and auditable." That is the listing's claim about the product. For the partner, the division of labor it describes is the key point: Claude is where the colleague pulls up plans and explores strategies, while SAM is the system credited with doing the math behind the numbers.